**Does Enterprise Frontier Safeguards eligibility get us out of retention for Claude Opus 5.6 on Bedrock? We have an S3 bucket connected already, if that matters.**

It can. Customers eligible for Enterprise Frontier Safeguards on Amazon Bedrock can qualify for zero data retention for their own use of Claude Opus 5.6, and an Amazon S3 bucket isn't required for that. Don't treat eligibility as proof, though. Confirm with AWS that zero data retention is on for your account before you rely on it.

Since you have a bucket connected, put a second question to AWS: does that bucket receive this model's data? Separately, if you're involved in the Cyber Verification Program, be aware that it has its own requirements.